**Q: If I remember correctly, on iOS both Zoom crash reporting and the log path go through `MobileRTC.shared()`. True?**

That's correct. For native crash debugging on iOS, the "SDK Logs & Troubleshooting" reference in the Zoom plugin for Claude (Anthropic's knowledge-work-plugins repository) makes two calls on `MobileRTC.shared()`:

```swift
// Enable crash reporting
MobileRTC.shared().setEnableCrashReport(true)

// Get logs
let logPath = MobileRTC.shared().getLogPath()
print("Logs at: \(logPath)")
```

Passing `true` to `setEnableCrashReport` turns crash reporting on in the Zoom iOS SDK. Calling `getLogPath()` returns the location of the logs, and the example prints that path so you know where to collect the files.